The `ANTHROPIC_API_KEY` environment variable should stay unset when you add, change, or delete OpenTelemetry destinations on the Claude API. A destination is the OTLP endpoint and credentials that receive API spans. While the variable has a value, the SDK and the CLI send that key in place of your sign-in or token. If such a request fails, clear the variable in your shell and try again:

```bash
unset ANTHROPIC_API_KEY
```